A film post-production house sends a farewell message to editors whenever a plugin is retired. It worked when one color-notes plugin was removed. It stayed silent when an old collection of plugins was removed in one go.

The Compliance API Activity Feed for Claude Enterprise organizations treats these two cases separately. `claude_plugin_deleted` is emitted only when a plugin is deleted on its own, either in claude.ai or through the Plugins API with `DELETE /v1/organizations/plugins/{plugin_id}`. When a marketplace, the collection that holds plugins, is deleted in claude.ai together with its plugins, the feed gets a single `marketplace_deleted` event and no per-plugin events.

The notifier should handle `marketplace_deleted` as well. On seeing it, the notifier can list plugins again and compare the result with its previous list to name the retired ones.